**Troubleshooting: a message request with a file ID that used to work now fails (Go)**

*Symptom.* A Go application uploaded a file to the Claude Files API, stored the ID, and referenced it in message requests. Those requests succeeded for a while and then began to fail.

*A cause to check.* The file may have expired. An upload can carry an expiry through the `ExpiresInSeconds` field of `anthropic.FileUploadParams`, and a message that references an expired file fails.

*How to check.* Look at the file's `ExpiresAt` value, which the Anthropic Go SDK returns in the metadata from `client.Files.Upload`. If `ExpiresAt` is the zero `time.Time`, the file has no expiry and the cause lies elsewhere. If it holds a time in the past, expiry explains the failure. Besides `Upload`, the `client.Files` service has `List`, `Delete`, `Download` and `GetMetadata` for working with stored files.

Check the headers too. Requests that still send the older beta header `files-api-2025-04-14` receive the expiry value only when one is set. Call `client.Files` with no beta header, on SDK 1.65.0 or later.

*Fix.* An expiry is fixed at upload and can't be extended, so upload the file again and store the new ID. A 90-day expiry is the longest allowed:

```go
temporary, err := client.Files.Upload(ctx, anthropic.FileUploadParams{
    File:             anthropic.File(report, "report.pdf", "application/pdf"),
    ExpiresInSeconds: anthropic.Int(7776000),
})
```

Here `report` is the opened file, and `temporary.ID` replaces the old ID.